A marketplace uses Claude to write product descriptions, and the newest prompt wins most head-to-head comparisons with the old one. Browsing the catalog, though, the developer notices that nearly every description now opens and flows the same way.

That pattern is cross-case mode collapse: outputs across all cases converging on one style. A per-case pairwise judge, a model that sees one input with two candidate outputs and picks the better, structurally cannot detect it. Each description can score "better than baseline" on its own, because the judge never views the set as a whole. Where sameness is a risk for the app, as it is in a catalog that shoppers scroll through, the eval should pair the judge with a programmatic or set-level diversity metric, one that looks across the outputs.